**Q: Where does the model choice go in the Claude Agent SDK's `unstable_v2_*` functions? Different place for each?**

It goes in an options object each time. `unstable_v2_createSession`, `unstable_v2_resumeSession` and `unstable_v2_prompt` all accept one, for example `{ model: 'sonnet' }`. Only the position of the object varies, as these three separate TypeScript snippets show:

```typescript
// New session
await using session = unstable_v2_createSession({ model: 'sonnet' });
```

```typescript
// Resumed session
await using session = unstable_v2_resumeSession(sessionId, { model: 'sonnet' });
```

```typescript
// One-shot question
const result = await unstable_v2_prompt('Question?', { model: 'sonnet' });
```

When creating a session, the object is the sole argument here. When resuming, it follows the session ID, and in the one-shot call it follows the prompt text.